Someone reading a summary that stops mid-paragraph benefits from knowing the cause. A Python application using the Claude Messages API can add a blank line and a bracketed note after the text, with one message for the token limit and another for a full context window. The `stop_reason` values `max_tokens` and `model_context_window_exceeded` select the note. Models before Claude 4.5 return the latter only with the `model-context-window-exceeded-2025-08-26` beta header.

```python
notes = {
    "max_tokens": "[Response truncated due to max_tokens limit]",
    "model_context_window_exceeded": "[Response truncated due to context window limit]",
}


def add_note(text, response):
    note = notes.get(response.stop_reason)
    return f"{text}\n\n{note}" if note else text
```